**Decision guide: choosing a data path in portfolio-rebalance-review**

The portfolio-rebalance-review skill, part of Anthropic's Claude for Financial Advisors plugin, gives Claude a different path depending on which portfolio systems it finds.

**First, what is reachable?** Claude checks its tool list. Where the session offers `ToolSearch`, which can hold tools back until it loads them, Claude also searches by name for each system the review reads that is not already listed, including the analytics platform. Tools found either way mean the system is connected and callable. Without `ToolSearch`, the list is every tool Claude has.

**If no system is connected,** the Connector Placeholder Convention applies. Claude says, "This is where I'd make a call out to [system] to pull [holdings/performance], but it isn't connected in this session," and offers to search the firm's document store for an existing export or statement. Only if that turns up nothing does it ask for a CSV/PDF export, a custodian statement or pasted holdings. The review continues with what arrives, and gaps are marked "— pending [connector]".

**If a portfolio system is connected but no connected system returns structured holdings,** Claude asks for them and stops. In one turn it names what it needs: each holding with quantity, market value and cost basis, and each account's registration. No review is written until those arrive.

**If more than one connected tool could supply holdings and performance,** most often two portfolio platforms, the Ask-Once, Then Route Convention sets a fixed order. Claude announces the next step, runs one household or entity search in one platform, asks the advisor once which system is the book of record (the one to rely on for this household), and pulls only from that one. Searching the second platform before the answer, guessing and merging both are all forbidden.